Search engineer Wei finds that the best precedent for a case often sits just below the top five results of her hybrid query. She would like a second scoring pass over a wider set, without making it mandatory for every deployment.

The Python handler `tool_hybrid_search_similar_frauds` in the Claude Cookbook's MongoDB fraud review agent for Claude Managed Agents has optional reranking, off by default (`enable_rerank=False`). Turning it on widens the fetch to `k * fanout` candidates; with the default `fanout=5` and `k` at 5, that is 25.

```python
def rerank_pool_size(k: int, fanout: int, *, enable_rerank: bool) -> int:
    return k * fanout if enable_rerank else k
```

Wei must also pass a `reranker` function. With one supplied, the handler sorts by `relevance_score`, removes duplicates by `transaction_id` and keeps the top `k`. If reranking is disabled or no reranker is given, it simply takes the first `k` candidates.